The $10 / $50 price and the beta `fast-mode-2026-02-01` in Messages API requests belong to Claude Opus 5's fast mode, a research preview offered on the first-party Claude API. The lower $8 / $40 price, with no beta flag to send, belongs to fast mode on Claude Opus 5.5. Microsoft Foundry users reach the Opus 5.5 version through its own deployment, `claude-opus-5-5-fast`, which is available only hosted on Azure.